A reviewer should be able to trace a weighted total without a calculator and read the ranking without working it out. To allow that, every cell pairs the raw score with its contribution (normalized score × weight), a dedicated column states each option's rank, and each score carries a citation to its source. This is the format of the options × criteria comparison table that `trade-study-report`, a Claude for Manufacturing skill, delivers.